One group of people, the security, legal, and compliance staff of a Claude Enterprise organization, is served by two features that don't do the same job. Three questions separate them: when does the feature act, what does it do, and which side places the call? A feature that acts before the model runs, issues allow or deny verdicts, and receives calls from Anthropic is Inference hooks. A feature that acts later, fetches data for audit and export, and answers calls that you make is the Compliance API.